`estimate.py` is the script that Anthropic's single-agent-loop-kit skill uses to estimate the baseline run from the token counts measured by the probe, a two-task trial run:

```bash
python3 <skill folder>/scripts/estimate.py <flow dir> probe --tasks <n> --reps <r> --heavy <k>
```

Here `k` is how many tasks are expected to be like the heavy one. Claude gives the person the range the script printed, not only the likely figure, and notes that the estimate rests on two tasks and its count of heavy ones. It then needs a yes to the baseline. The caution exists because a probe of one light task scaled up can be several times too low.